# Claude Duet and the Claude App

Claude Duet, available as a research preview, is a proactive agent: an assistant that does not have to wait to be asked before doing something. A person messages it the way they would message a trusted coworker, by typing or by voice, in one ongoing thread. That thread is the starting point for a quick request, for a bigger task, and for ongoing work that Claude Duet keeps moving while the person is away.

Claude Duet and the Claude app are two separate apps, and the Claude in each is the same. Claude Duet runs on the person's existing Claude account, so the memory, skills and connectors already set up in Claude are available to it.

The two apps differ in who starts the exchange. The Claude app waits for the person to open a chat, and the person then works on something alongside Claude. Claude Duet comes to the person. It sends a short brief each morning on the most important items in email and calendar, keeps tabs on connected apps through the day, and sends a message when something needs attention.

Work in Claude Duet also continues after the person steps away. It has its own computer in the cloud, so it can keep going once the app is closed, and it sends a notification when something is ready or needs review. For those messages to show up on a phone, notifications have to be turned on, which is one of the setup steps.

Whether a person can use Claude Duet during the research preview depends on their plan and country.